**Downscaled screenshots need two-way conversion**

Sending Claude screenshots of a different size than the real display creates two coordinate spaces, and your code bridges them. Incoming points (`coordinate`, `start_coordinate`) go from screenshot pixels to display pixels before the mouse moves, and a `zoom` `region` is scaled by that factor too. The outgoing position from `cursor_position` travels the other way, from display pixels to screenshot pixels. Only a click or scroll lacking `coordinate` is exempt, because it acts at the cursor. All of this work belongs in your driver, the subclass of `BetaAbstractComputerToolset20260801`, the beta computer use class in Anthropic's Python and TypeScript SDKs.